`tokenApi.getVideoSdkToken(sessionName, userName)` is the first call in the Android session join example of the Zoom plugin's Video SDK skill, part of the partner-built Zoom plugin in the anthropics/knowledge-work-plugins repository. It receives the session name and the user name and returns a value that the example stores as `token`. That value is held through SDK initialization and listener registration, then handed to `videoSdk.joinSession`.

```kotlin
val token = tokenApi.getVideoSdkToken(sessionName, userName)

val joinResult = videoSdk.joinSession(
  sessionName = sessionName,
  userName = userName,
  token = token
)
```